The parenthetical "(~ $Y at your reported $X/mo)" is the only place dollars appear when a Claude API savings ceiling rests on app-side `usage` logs or a user-reported bill total alone. In that situation each cost lever's ceiling is quoted as a percentage of the current bill. The percentage is what the report claims; the dollar amount in parentheses is just the user's own arithmetic on the total they reported.